**Q: I pasted the key set of our self-hosted Claude Managed Agents deployment into the authorization server's config by hand. When new keys arrive, can I append them during the next maintenance window?**

Neither appending nor waiting fits the rule. A pasted key set has to be replaced at once, and with the whole new set each time. If you registered a client for the deployment, its copy of the key set needs the same immediate replacement.

The other option is fetching the key set from the deployment's `jwks_uri`. In that case, keep a fetched copy for 5 minutes at most. Either way, this key set is what your server uses to verify workload authorization grants, the JWTs that the deployment signs and exchanges for access tokens.